**Q: I've carried a pager for years. As I understand it, Anthropic's idea of an on-call agent cuts humans out of incidents altogether. Correct?**

No, humans stay in the picture. In Anthropic's guide "Scaling agentic coding across your organization" (insights as of August 2025), the on-call agents escalate when human judgment is required, and only then.

The guide calls this category "intelligent on-call automation." It describes agents that monitor system health, parse complex log files, correlate errors across microservices, and implement targeted fixes. According to Anthropic, such agents can handle routine incidents like memory leaks, database connection issues, or service scaling. The category is one of the guide's five examples of specialized agents that teams can build on agentic coding platforms like the Claude Code SDK.